**Intapp Celeste connector: workflows in Claude projects**

The Intapp Celeste connector has a stated aim beyond handling individual records. Its Claude Marketplace listing says it is meant to make the workflows that users depend on in Intapp Celeste available for integration into their Claude projects. The listing attaches a condition about oversight to this aim: the workflows come "with the governance your clients demand". That governance claim is the listing's own, addressed to Intapp Celeste users who serve clients.